**When Claude's code runs all the way through without asking**

If JavaScript that Claude wrote in Claude Code's experimental Code Mode completes without a single permission prompt, that is possible behavior in two permission modes: auto and `bypassPermissions`. Even in those modes a prompt can appear, for example when the code attempts one of the actions no mode auto-approves. Both the checks applied to the code and your ability to keep talking with Claude during its run depend on the same setting, the session's permission mode.